`src/managed-agents.ts` and `src/tools.ts` are the two files a developer edits to add a tool to the Managed Agents MCP server (TypeScript) quickstart. The SDK call is written in `src/managed-agents.ts` first. The tool is then registered in `src/tools.ts` with a zod schema and a scope, which takes one of three values:

```
"agent"
"session"
"listing"
```